**Q: I'm new to accessible graphics. How do the diagrams in these math checks get described for someone who only has the text?**

An inline `<svg>` read back as text says nothing about what it shows, so Anthropic's k12-check-for-understanding skill has each figure carry its meaning in words through two elements:

```html
<title>4 groups of 3 dots each</title>
<desc>Four squares in a row. Each square contains 3 dots, for 12 dots in total.</desc>
```

The `<title>` names the structure in the terms the item is read in, which is why it says "4 groups of 3 dots each" and not "dice". The `<desc>` adds what a student needs to work the item from that text alone. Students are the audience for both elements, so both are written to read at the grade's level.